**Why the look of a QuickDesign UGC video is decided at the image stage**

A UGC (user-generated content) ad made with the QuickDesign skill, part of the anthropics/claude-plugins-community repository, passes through two models. First, `nano-banana-2` edits the creator's avatar photo, for example to put a product in her hand. Then Seedance R2V, a reference-to-video mode, produces the video segment. The two steps are linked by one image: the `nano-banana-2` edit is passed in as `@Image1` for Segment 1, and Seedance derives its first frame from it.

That link explains the skill's concern with the still image. According to its reference file `avatar-edit-not-regenerate.md`, an edit that looks "AI-rendered polished" rather than "real creator selfie" passes its polish on to the entire 12-second video, and the UGC authenticity is lost. The skill therefore applies its edit-not-regenerate rule, which says to modify the user's photo instead of composing a new frame, at the `nano-banana-2` stage and not at the Seedance stage. Its reasoning is that the aesthetic is already locked by the time Seedance runs.

Two checks surround the image edit. Before submission, Claude re-reads the prompt and removes "photo-realistic", "high-resolution", "professional" and "studio quality" if they appear, since the skill holds that these terms trigger regeneration in `nano-banana-2`. After rendering, Claude looks at the output and judges whether it resembles the user's own selfie with a tweak or a fresh AI render of a person who merely resembles the user. The former is correct. The latter indicates that the prompt was compose-style, meaning it asked the model to compose a new image rather than edit the existing one.